# How rejected Auto mode review requests appear to users

In Claude Desktop on third-party (3P), Auto mode sessions send requests through the LLM gateway that ask for the provider's Auto mode review. Either the gateway or the provider behind it can reject those requests. The telltale pattern is that all Auto mode turns fail while freshly started Code sessions in **Manual** mode run normally. There is no fallback in this situation: the built-in safety check does not take over after errors of this kind.

The wording on screen hides the cause, because it never names Auto mode or the **Server-side Auto mode checks** setting. It depends on the status that came back:

| Response | Delay | Code shows | A task shows |
|---|---|---|---|
| `401`, static API key | None | `Credentials rejected` | |
| `401`, sign-in through an identity provider | Can retry for a few minutes | `Authentication failed` | |
| `404` | | `Model isn’t available` | `This model isn’t available` |
| `500` with a `request-id` header | Retries for about three minutes | `Server error` | `Claude is temporarily unavailable. Try again in a moment.` |

These messages read like problems with a key, a model name or an outage. Before treating them that way, an administrator can have the user start a new Code session in **Manual** mode and see whether it works.

The lasting fix is to bring the gateway up to the Auto mode review requirements. One interim measure is setting `inferenceGatewayAutoModeServerChecks` to `false`, which turns off server-side Auto mode checks. That measure has an expiry: on its own it helps only until the built-in safety check ends.